Transcripts and Safety Cases are stored in the bucket you select under **Safety Case and Transcript storage** for an Enterprise Frontier Safeguards (EFS, beta) workspace, but the test-request check doesn't confirm them. On Claude Models on Google Cloud (Anthropic managed), the objects that turn up in your bucket after test requests are Sealed Safety Data. Their presence tells you nothing about whether Transcripts or Safety Cases are arriving, so treat those as unconfirmed by the objects alone.